**OpenAlex**

OpenAlex is described in its Claude marketplace listing as a free, open index of the world's scholarly research. The listing puts its coverage at more than 250 million works, a count that spans journal articles, preprints, books and datasets. Alongside the works themselves, the index records the citations that connect them. It also holds 100 million+ author profiles, which are linked to the institutions, journals, funders and topics behind them. A connector lets Claude search this index.